**We can't hold on to the leftover EFS objects. Who do we ask, or do we just remove them?**

Ask your Anthropic account team. With Enterprise Frontier Safeguards (EFS, in beta), the objects that Anthropic writes to your Amazon S3 bucket should stay exactly as they are. That includes the leftovers under `slab/`, `slab-manifest/`, and `media/` for as long as a workspace uses the bucket.

One exception applies: deleting the storage destination, which is Anthropic's record of the bucket. On Claude Platform, that process has you empty `slab/` and `media/` yourself if objects remain a few days after the retention period ends for the last data sent there. Outside that process, the account team is the route for objects you can't keep.